Last week's batch at a textbook publisher finished on schedule, but the results disappointed the editors: several broken exercise answers slipped through. The developer's instinct is to paste five new instructions into the prompt and try again.

She is right that the prompt is the lever. With dynamic workflows in Claude Managed Agents (beta), the agent writes each run's workflow from what its `system` prompt says. The prompt therefore governs how a run works as well as when one starts. Lines can ask for a second agent to review every item, for a failed agent not to fail the run, for the date and time to be passed along, or for a time limit.

The order matters, though. To improve on a run that has already happened, she reads the workflow that the agent wrote before changing anything, and only then adds the lines that the job calls for, worded for textbook chapters.